For months, an architect named Hana had Claude Cowork write site reports to her laptop and read drawings from two project directories she had opened up to it. Now her Max account has moved to the new Claude experience, which merges Cowork and chat, and she wants to confirm both where her reports went and which directories Claude can still reach.

Claude Desktop lists these under two names. The folder Cowork saved its work to is still there, and Hana finds it by looking for Storage folder in Settings. The folders she gave Cowork access to appear under Trusted folders. Claude reaches her local files only while Claude Desktop is open. The merged experience is available on Pro, Max, and Ultra plans, and on Team and Enterprise plans where Chat and Cowork unified is turned on.